**Can I defer loading for just a couple of browser toolset members and load the rest up front?**

Not among the members that are enabled. In the Claude Messages API, the browser toolset (`browser_toolset_20260801`) lets you override each member under its name in `configs`, and one of the settings is `defer_loading`, an optional boolean or null that defers loading for that member. Although you write it per member, it comes with a consistency rule: the value must resolve to the same thing on every enabled member of the toolset.

A mix in which one enabled member resolves to true and another resolves to false breaks that rule. The requirement is stated for enabled members, that is, the ones offered to the model, so check all of those together whenever you change `defer_loading`.